To tell the Anthropic Terraform provider which organization to manage, give it the UUID that `ant auth status` or the Claude Console settings show. A run halts when the credentials are for a different organization, unless you supply `unchecked` in place of the UUID. The default `anthropic` platform demands this value, and every other platform disallows it. The argument is `organization_id`.

```terraform
provider "anthropic" {
  # The organization to manage. `ant auth status` shows its ID.
  organization_id = "00000000-0000-0000-0000-000000000000"
}
```